**Lowercased or padded Slack IDs in Claude Tag requests**

Normalizing identifiers to lowercase, or leaving a trailing space or hyphen on one, breaks Slack's own IDs in the Claude Tag API (beta, Claude Enterprise organizations only), since only capital letters and digits may follow the first letter. A value of 33 or more characters is refused too, and so is one with the wrong opening letter, such as a `slch_` or `slws_` ID that the API issued. These rules cover query parameters and fields under `slack` in a request body, and each violation returns `400`.